A consulting firm director notices that her staff only use AI to speed up repetitive chores, and she wonders whether it has a place in the firm's real thinking work. Section, an AI workforce transformation company, made that shift, according to COO Taylor Malmsheimer in Anthropic's case study. In August 2023, she and CEO Greg Shove had AI platforms role-play a board member to prepare for a meeting, and Claude's predictions proved close to the board's feedback. Before that, Malmsheimer said, most internal use cases came from the operations team and amounted to "automated this process that took me forever." Afterward, leaders developing intellectual property saw Claude as a partner "in developing that IP, in this thinking and preparation."